To find where a keyless workload's Claude API usage is attributed, look at the workspace its access token is scoped to. That workspace also supplies the rate limits the workload runs under, exactly as it would for an API key. This behavior applies to federated tokens, the short-lived credentials Anthropic returns when a workload exchanges its identity provider's JWT through Workload Identity Federation.